**Q: In the Zoom plugin's Team Chat skill, LLM assistants count as "automation," right?**

No, the skill files them under integrations. In `build-zoom-team-chat-app`, the Zoom Team Chat reference skill of the partner-built Zoom plugin in Anthropic's knowledge-work-plugins repository, the integration use cases are LLM-powered assistants, database queries, external API integration and file/image sharing.

Automation is a separate category with four different items: scheduled messages, auto-responses, data collection and report generation. Auto-responses are therefore listed as automation, while an assistant powered by a language model is listed as an integration. The skill's pattern for such an assistant is:

```
User Input → Chatbot receives → Call LLM → Send response
```